Teams whose Zoom Phone call analytics still rest on legacy call logs can migrate them to call history/call elements, and administrators can automate the call-handling settings that apply to users, auto-receptionists and call queues. The Zoom plugin for Claude in Anthropic's knowledge-work-plugins repository treats each of these as a scenario within its `build-zoom-phone-integration` reference skill.